**I'm a coordinator, not a recruiter, and I spend half my day checking who's interviewing whom. Does the Greenhouse plugin have a calendar view that works for me too?**

Yes. The `interview-week` skill in the Greenhouse plugin for Claude shows a recruiter's or a coordinator's interview calendar from Greenhouse. It covers the next 7 days, with interviews laid out by day and time. Each entry gives the candidate, the req (job requisition), the interview and its status. The skill also shows who is on each panel, which answers the question of who is interviewing whom.